**What did Anthropic's changelog roundup for December 14–18, 2026 cover?**

Anthropic's post "Also shipped this week: December 14–18," dated Dec 19, 2026, listed updates in two groups, one for developers and one for admins. Its opening summary picked out three highlights. Developers gained keyboard text selection and link opening in Claude Code's fullscreen mode, and they gained a way to bring back older messages in Claude Code for VS Code. Admins gained the ability to set up company sign-in for Claude Code through their organization's LLM gateway. Other items in the post touched Claude Desktop, Claude Code on the web and Claude Tag in Slack.